Twenty-four hours is the window for app permissions in computer use on macOS: on a new prompt, apps allowed within that period are available to Claude once more. Claude Code 2.1.345 restored this. That release also restored standing permissions in auto memory, so an instruction you asked Claude to remember, such as "always push after you commit", can be acted on without a fresh question every time.